Two teams can change the same billing secret and get different results. One rotates it from a pipeline with an update request to the Claude Tag API, which is in beta for Claude Enterprise organizations only, and the credential still answers to the identifier it had before. The other has an administrator replace the secret in claude.ai, and the credential comes out with a fresh identifier. The value in question is the `id` of a credential in a Claude Tag Bundle, which holds secrets for the services that Claude calls from Slack.